**What output should I expect from a three-request Claude session where request three suddenly gains a `system` prompt? I got one dropped entry and a colleague got two.**

Both results are plausible. With the `thinking-binding-controls-2026-08-01` beta header and `prefix_mismatch_behavior` set to `"drop_block"`, the new prompt changes what precedes the earlier thinking blocks. The third response's `input_transformations` therefore lists them, shown here as type, path and reason:

```text
thinking_dropped messages.1.content.0 prefix_binding_mismatch
thinking_dropped messages.3.content.0 prefix_binding_mismatch
```

You see two entries when `claude-opus-5-6` thought on both earlier turns. With adaptive thinking it can skip a turn, which lowers the count. Setting `"error"` instead of `"drop_block"` changes the outcome: the Claude API rejects the third request with the 400 error saying the block is bound to a different conversation.